An executive assistant notices something odd: Claude can't read a labeled meeting invitation in her inbox, but it can tell her about the same meeting from her calendar.

Her company uses the local Microsoft 365 connector in Claude Desktop with a `sensitivityLabels` list, which blocks certain files and Outlook email carrying listed Microsoft Purview sensitivity labels. Email checks start with Claude Desktop 5.1231.0. The invitation is blocked because it's an email with a listed label. The calendar event is separate content, and it isn't blocked even when its invitation is.

Several other kinds of Microsoft 365 content also fall outside the list: Teams messages, SharePoint site pages and list items, and meeting transcripts. An administrator shouldn't count on the label list for any of them, and the organization's own access controls remain necessary.